**Style change refused in a session that skips `local` settings**

Some Claude Code sessions don't load `.claude/settings.local.json`: a CLI session launched with `--setting-sources` missing `local`, for example, or an Agent SDK session with `"local"` absent from `settingSources`. A style saved to that file would never take effect in them. Claude Code therefore declines and answers `Output styles are saved to local settings (.claude/settings.local.json), which this session doesn't load, so the style can't be changed here.` The two commands that write to the local file, and so trigger this answer, are `/config outputStyle=<style>` and `/output-style <style>`.